The QuickDesign skill's cardinal rule for the closer, the final segment of a multi-segment video, is never to use a "still life" reference image. By that it means an image where the subject is already in their final pose: lying down, fully relaxed, hands at sides, mouth closed. According to the skill, Seedance (the video model, offered as Seedance 2.0 in the QuickDesign CLI) then has nowhere to go and produces 11 seconds of frozen output that looks dead.